**Lab exercise: adapt one Claude Sonnet 5.6 call to different workloads**

Run this Messages API call with the Python SDK. It meets the request requirements of Claude Sonnet 5.6 without a `thinking` field.

```python
client = anthropic.Anthropic()

response = client.messages.create(
    model="claude-sonnet-5-6",
    max_tokens=4096,
    messages=[{"role": "user", "content": "Explain what a message queue does."}],
    output_config={"effort": "medium"},
)

print(f"Stop reason: {response.stop_reason}")
for block in response.content:
    if block.type == "text":
        print(block.text)
```

**Task 1: resize the limit.** Three services ran without thinking and will use `low` effort. Thinking consumes output tokens, so choose a new `max_tokens` (`maxTokens` in Java and PHP, `MaxTokens` in C# and Go) for each.

| Service | Old limit | Add | New limit | Recommendation |
| --- | --- | --- | --- | --- |
| Report writer | 6,000 | About 16,000 | About 22,000 | Move |
| Spam classifier | 100 | About 1,024 | About 1,124 | Move |
| Help desk chat | 2,000 | About 1,024 | About 3,024 | Test first |

Coding and agent services follow the report writer's row. Chat and support need a test because replies can start later.

**Task 2: find the service that must stream.** The report writer must. Its new limit exceeds 21,333, above which the SDK requires streaming the response.

**Task 3: continue the conversation.** Build a second request and respect two rules for `messages` (`Messages` in C# and Go). Don't end the array with a prefilled assistant turn, meaning a reply that you started yourself. When you send thinking blocks back, leave everything ahead of them unchanged. Claude Sonnet 5.6 can return a 400 error for either mistake.